**Q: Reviewing a design doc for an internet-connected computer use agent. What safeguards should I look for, and what does each one protect against?**

Claude's computer use tool carries risks that standard API features don't, and internet access heightens them. Check the design against four suggested precautions:

1. **Isolation:** a dedicated virtual machine or container with minimal privileges, to prevent direct system attacks or accidents.
2. **No sensitive data:** the model gets no access to things like account login information, to prevent information theft.
3. **Domain allowlist:** internet access is limited to approved domains, to reduce exposure to malicious content.
4. **Human confirmation:** a person approves decisions that might have meaningful real-world consequences, along with tasks needing affirmative consent, such as agreeing to terms of service.